**Is the 28-day clock counted from the day the Safety Case opened?** I was going to add 28 days to the case's timestamp and schedule downloads from that.

No, the clock runs from the flagged message's own `created_at`. In the beta Safety Cases API, each message read returns the expiry time in `content_expires_at`, which is at most 28 days after the message was created:

```json
{
  "created_at": "2026-11-23T17:58:12.482913Z",
  "content_expires_at": "2026-12-21T17:58:12.482913Z"
}
```

Don't schedule against that value either, because a message can stop being readable before it. Leaving the Safety Case open adds no time. Read and save each message in the case's `transcripts` list as soon as the Safety Case arrives from Anthropic.